Who supplies the credentials separates two of the auth types that Claude's MCP client supports. When the user enters a URL and credentials while connecting, Snowflake-style, the type is `custom_connection`. When a partner hands its `client_id` and `client_secret` over to Anthropic and use is gated by the user's consent, the type is `oauth_anthropic_creds`. The `build-mcp-server` skill in Anthropic's mcp-server-dev plugin directs developers interested in either one to contact `mcp-review@anthropic.com`.